Debt maturity or refinancing dates, capital markets days, investor or analyst days, annual shareholder meetings and the quarterly earnings date, along with whether it falls pre- or post-market, form one group of catalysts titled "Earnings & Financial Events". Three other groups sit beside it: corporate events, industry events and macro events. That four-way sorting is used in the catalyst-gathering step of the `catalyst-calendar` skill, which Anthropic publishes in the anthropics/financial-services GitHub repository.